Dog-boarding kennels often open their rates on a separate page. A finder app's executor gets a `left_click` followed by `list_tabs` in the same turn, and the click spawns such a page. Since both replies would describe identical tabs, the developer considers reporting them once.

Both need the report under the browser use tool (`browser_toolset_20260801`). In a batch, the `browser_state` block, your application's description of open tabs, goes on the result of the call during which the change took place. The click's result therefore carries the full `tabs` list and the `tab_opened` entry in `state_changes`.

The `list_tabs` result gets a block of its own as well. Every successful tab-management result (`new_tab`, `switch_tab`, `close_tab`, `list_tabs`) has exactly one `browser_state` block as its `content`, even when an earlier result in the turn reported that state. A failed call in the batch carries no block.